**What Claude Desktop saves with the GitHub CLI sign-in**

GitHub CLI sign-in, used by the local GitHub connector in Claude Desktop 20.10192.0 or later when the `managedMcpServers` entry has no `clientId`, leaves the token with GitHub CLI (`gh`). Claude Desktop on third-party inference saves the user's answer to the connection prompt and the name of the GitHub account. It reads the token from GitHub CLI each time the connector starts. If GitHub CLI is later signed in to another account, the user has to connect again.